Hoping to swap out an old command, a QA lead named Femi puts a new version with the same name into an extra folder of his Claude Code plugin. He lists the folder in `plugin.json` and assumes the newer one will win.

```json
{
  "commands": [
    "./commands",
    "./experimental-commands"
  ]
}
```

It won't, because Claude Code merges components rather than overriding them. Components from all locations load, whether they come from default directories or from custom paths in the manifest. Nothing is overwritten, and every discovered component registers. When names conflict, the result is an error.

Since both of Femi's commands are discovered and share a name, they conflict. He resolves it by renaming the new command or removing the old one.